`jsonschema.Reflector`, from `github.com/invopop/jsonschema`, can produce a tool's input schema for the Anthropic Go SDK out of a Go struct. It is configured with `AllowAdditionalProperties: false` and `DoNotReference: true`. The reflected `schema.Properties` and `schema.Required` are copied into the matching fields of `anthropic.ToolInputSchemaParam`, and field descriptions are taken from `jsonschema_description` struct tags.

```go
func GenerateSchema[T any]() anthropic.ToolInputSchemaParam {
	reflector := jsonschema.Reflector{
		AllowAdditionalProperties: false,
		DoNotReference:            true,
	}
	var v T
	schema := reflector.Reflect(v)
	return anthropic.ToolInputSchemaParam{
		Properties: schema.Properties,
		Required:   schema.Required,
	}
}
```